A client of self-hosted Claude Managed Agents can silently get the opposite memory store permission after an upgrade from 0.16.0 or earlier. This affects clients that specify the permission as a number, because later releases exchange what the numbers mean. Replace the number in the `access` field with one of the names, `read_write` or `read_only`.